`media_download_failed` is the HTTP 400 code that the Claude Messages API (`POST /v1/messages`) returns when one or more images or documents in a request could not be downloaded from their URLs. Trying again with the same request is not expected to help. For each block listed in `paths`, fix the URL, send the content another way, or remove the block, then retry.